An airline baggage-claims inbox is moving from Claude Sonnet 4.6 to Claude Sonnet 5. The engineer in charge plans to tidy the old instructions along the way and has to tell finance what to expect.

The tidying is called a prompt audit: patterns written for the older model are removed from the system prompt. Anthropic measured this same migration in its support-desk evaluation of 44 tickets. Going from Claude Sonnet 4.6 to Claude Sonnet 5, the audit took 14% off the cost per ticket at the same accuracy. The accuracy differences were within noise.

The supportable forecast is therefore a cost saving, with no promised quality gain. The engineer can audit the prompt as part of the switch and run past claims on Claude Sonnet 5 with both prompt versions to see whether a similar saving appears.